**The `org:admin` scope and Federation Issuers**

`org:admin` is the OAuth scope that the Claude API demands on every Federation Issuers endpoint. The requirement is identical for create, list, get, update and archive, so the read operations need it just as the write operations do. The credential has to be an OAuth access token carrying that scope. Admin API keys are not accepted by any of the five endpoints under `/v1/organizations/federation_issuers`. Anthropic's reference for these endpoints points readers to "Manage WIF with the Admin API", where WIF stands for workload identity federation.